# Kept and dropped: what the CAISey onboarding example contains

When onboarding in Anthropic's Claude for Financial Advisors plugin shows a new advisor an example from CAISey, CAIS's assistant, the example is one education question about interval funds and their repurchase windows. The plugin's CAIS onboarding rules sort the parts of that exchange into those Claude carries and those it leaves out.

| Part of the exchange | What the rules tell Claude |
| :-- | :-- |
| Identity request | None is carried, because the question names no household |
| Further questions | None; the question is asked once and nothing after it |
| Text of the answer | Shown in CAISey's words |
| Follow-up topics that CAISey offers | Not asked, and the list is not shown |
| Any line about how the information may be used | Left out |
| Bracketed numbers in the answer | Kept |
| Citations | Each number's citation given once, under the answer |
| Session link | Given after the citations, with its whole address |

The citations come from this answer's own `citations` list, and they take the form set in `ask-caisey.md` under "Reading an answer":

```
[1] [CAIS citation <citation_id>: <file_name>, page <pages>]
```

The items on the kept side tie the answer to where it came from. A bracketed number in CAISey's text has a matching citation line below it, and the session link is presented as where the advisor can read the thread in CAIS with its sources. The follow-up topics are excluded twice over, since Claude is told neither to ask them nor to display them.